The `token_url` and `grant_type` keys under `inference.credentials.exchange` are what a self-hosted Claude Managed Agents server needs to trade a signed assertion for a model gateway token with the `oauth_exchange` supplier. `token_url` is the OAuth token endpoint, and `grant_type` is the grant type that the server sends. An exchange requires both. The optional `scope` holds space-separated scopes. `encoding` is `form` by default and also accepts `multipart`.

```yaml
inference:
  credentials:
    exchange:
      token_url: https://auth.example.com/token
      grant_type: "urn:ietf:params:oauth:grant-type:jwt-bearer"
      scope: "<scope-1> <scope-2>"
      encoding: form
```